Questions about incidents, on-call, services or reliability data can be put to the Rootly plugin for Claude in ordinary natural language. The plugin turns such a question into calls to the Rootly API, and what comes back to the user is a structured answer. The part of the Rootly incident management plugin that performs this translation is called `ask`.